**One variable to overwrite each turn**

A client that lets the Claude Messages API hold its conversation needs to track a single pointer and replace it after every response. The pointer starts as the `id` returned by the request that sent `"thread": {"type": "create"}`, under which the API stored the conversation along with Claude's answer. Older values are spent, because each `id` accepts one continuation and the history only grows at its end. In message threads (beta) the pointer is sent as `previous_message_id`:

```json
"thread": {"type": "continue", "previous_message_id": "<previous response id>"}
```